A leftover `ANTHROPIC_API_KEY` and a null token are the two mistakes that can shift a charge from the customer to you in Claude Platform Linked billing (beta). With the key set, the `ant` CLI and any Anthropic SDK client that reads the customer's access token from `ANTHROPIC_AUTH_TOKEN` send the key instead, so unset it. With a null token, the SDK might fall back to your own credential, so stop before building the client when your lookup finds nothing.